**We only have Claude Console, not Claude Enterprise. Is the Compliance API closed to us?**

*A teammate told me it's an Enterprise-only product, so I never looked at it.*

Your teammate is mistaken. The Compliance API gives both Claude Enterprise customers and Claude Console customers programmatic access to their organization's Activity Feed, which is the list of activity events served at `GET /v1/compliance/activities`. Security, legal, and compliance teams use the API to audit activity, to retrieve or delete content, and to feed events into downstream tooling.

Claude Enterprise does get wider coverage. The content endpoints (chats, files, projects, project attachments, and sessions) serve Claude Enterprise data only. What any caller can reach also depends on the type and scopes of the credential it uses.